**Does `UpdateUserProfile` cover every POST under a profile?**

*On Claude Platform on AWS, vault credential writes roll up into `UpdateVault`. I'm guessing the user profile enrollment URL rolls up into `UpdateUserProfile` the same way?*

User profiles differ here. `POST /v1/user_profiles/{id}/enrollment_url` has a dedicated IAM action, `CreateUserProfileEnrollmentUrl`. The remaining routes map as follows:

| Route | Action |
| --- | --- |
| `POST /v1/user_profiles` | `CreateUserProfile` |
| `GET /v1/user_profiles` | `ListUserProfiles` |
| `GET /v1/user_profiles/{id}` | `GetUserProfile` |
| `POST /v1/user_profiles/{id}` | `UpdateUserProfile` |
| `DELETE /v1/user_profiles/{id}` | `DeleteUserProfile` |

All six actions are account-scoped, so grant them with `Resource: "*"` instead of a workspace ARN.